**Q: How do I signal that calling my MCP tool twice with identical input does nothing extra the second time?**

Set the `idempotentHint` tool annotation to true. As described in the best practices reference of the mcp-builder skill in the anthropics/skills repository, `idempotentHint` is a boolean meaning that repeated calls with the same arguments have no additional effect. Its default is false, so a tool does not claim this property unless its author sets it. The annotation belongs to a set of four that help MCP clients understand tool behavior, and it carries the same warning as the rest: it is a hint, not a security guarantee. A client should not make a security-critical decision on the strength of `idempotentHint` alone.